When an MCP App runs its own OAuth flow, it needs a single sandbox origin shared across conversations in Claude. A developer gets that shared origin by setting `_meta.ui.domain` on the app's resource, using a value derived from a hash of the connector URL. This option is closed to a connector that runs as a local stdio server, since no URL exists for it. Such a server has to be deployed as a remote connector first.